**Letting Claude Code plugin users follow commits**

Some maintainers want their commits to reach users without editing a version number for every release. In a Claude Code plugin marketplace, they get that by declaring no `version` at all. Removing it from only one location isn't enough: neither `plugin.json` nor the marketplace entry may carry the field. Two install types fall outside this option, namely plugins from a `command` source and plugins that load in place from a marketplace a user added from a local path.